**Why a Claude apps gateway can't distribute its own address**

Before Claude Code can receive anything from a Claude apps gateway, it has to know where that gateway is. That location comes from the login keys `forceLoginMethod` and `forceLoginGatewayUrl`, so the gateway cannot be the one to send them. Writing `gateway.yaml`, the file that configures the gateway's listener, sign-in, upstreams and policies, therefore does not connect any developer by itself. An administrator has to point each developer machine at the gateway separately, and the mechanism for doing so is Claude Code's managed settings on the client side.